**The 4D Framework and the Two Nested Loops**

Anthropic's AI Fluency Framework defines AI Fluency as the ability to interact with AI systems in ways that are effective, efficient, ethical, and safe. Claude Academy teaches the framework in the lesson "The 4D Framework", part of the course AI Fluency for Creative Work.

The framework divides fluency into four competencies, each beginning with the letter D: Delegation, Description, Discernment, and Diligence. It is also called the 4D Framework. The four competencies are interconnected and interlocking, and they pair up into a structure called the Two Nested Loops.

*The inner loop.* Description and Discernment run inside the work. In this loop you describe what you want, evaluate what comes back, and refine. A writer who explains the tone of a scene to an AI system, judges the draft that it returns, and then adjusts the request is running the inner loop.

*The outer loop.* Delegation and Diligence run around the work. This loop holds the decisions about what gets handed over and what stays yours, along with the responsibilities that you carry when the work goes into the world. The same writer is in the outer loop when choosing to keep the dialogue in her own hands, and again when she takes responsibility for the finished story at publication.

Position tells the two loops apart. Describing, evaluating and refining happen within the work, so they belong to Description and Discernment. Handover decisions and responsibility for released work surround it, so they belong to Delegation and Diligence.